The `/one-pager` command of the Investment Banking plugin, in Anthropic's anthropics/financial-services repository, arranges its company strip profile in four quadrants. Top-left holds Company Overview bullets, and top-right holds Business & Positioning bullets. Bottom-left is a Key Financials table. Bottom-right offers a choice: either a stock chart together with shareholders, or recent news about the company.